Roughly 195k words separate two estimates of what 1M tokens can hold in a Claude model: about 750k words in one case and about 555k words (2.5M Unicode characters) in the other. A related approximation equates 150k words with 200k tokens. The larger 1M-token estimate applies to earlier models, and the smaller one to models on the current tokenizer, whose introduction came with Claude Opus 4.7.